Halfway through scoring his retrieval pipeline, a junior engineer spots an error line in his notebook and reaches for the stop button, assuming the whole run is ruined.

He is following the Claude Cookbook guide "Retrieval augmented generation" (July 2, 2024), whose end-to-end evaluation has a judge model grade 100 generated answers and reply in XML. The guide's own recorded run, with Claude 3 Haiku generating and Claude 3.5 Sonnet judging, occasionally logged the same kind of message:

```
ERROR:root:XML parsing error: mismatched tag: line 9, column 182
```

That run did not stop. The progress bar showed 19/100 right after this line, the evaluation went on to the next question, and it later printed `Processed 20/100 questions. Current Accuracy: 0.7000`. An occasional mismatched-tag message therefore appeared in a run that kept working, and he can check whether his own progress bar is still advancing before interrupting.